Automated sync in Argo CD restores a Deployment, so an Application that you won't reuse has to be deleted when you respond to a compromised Claude Enterprise MCP tunnel. Other tools have leftovers too. The Docker Compose daily renewal must go unless the directory is reused, and an install made with `kubectl apply` needs its manifests' resources deleted from the cluster. All three belong to handling what can still run, which precedes deleting the credentials.